Henrik maintains a provisioning script that sets up a new team area on the Claude platform whenever his consultancy starts a project. His serializer writes `null` for every option that the project lead leaves blank, and he wants to know whether that habit is safe for the data-handling options.

It isn't. In the beta Workspaces API on the Claude platform, those options belong to `BetaInferenceDataPrivacyCreateParam`. This object specifies where the Workspace's retained inference data and transcript copies go, and whether Anthropic's human review applies. Its rule for blank values is short: "A member cannot be null; omit it instead."

Henrik changes the serializer so that a blank option is dropped from this object entirely. A key appears in it only when the project lead has supplied a real value, and an unfilled option produces no key at all.